**Does the MCP Security Interest Group secure the hosted MCP Registry?**

It doesn't. Running and securing the hosted Registry service for the Model Context Protocol (MCP) belongs to the Registry Working Group (Registry WG), and operating that service is out of scope for the Security Interest Group. What the Security Interest Group contributes is threat input on provenance and publishing. There is overlap in subject matter: server identity, provenance and discovery metadata, which the Server Card WG and Registry WG deal with, intersect with the Security Interest Group's concerns about server admission and the supply chain. Questions about how the hosted service is run and protected are for the Registry WG.